**Looking for a purge command for cached Claude prompts**

Anyone hoping to wipe stored prefixes between test runs on the Claude API will find no manual way to do it. Entries leave by going unused, with at least 5 minutes of inactivity needed before a prefix lapses. Standard entries last a minimum of 5 minutes and extended entries a minimum of 1 hour, and deletion comes soon after that point but is not instant. This automatic expiry is how prompt caching removes content.